With 600 labelled examples, the team behind a Claude-powered invoice extractor has cases to spare. They want a final figure that played no part in choosing which round of changes to keep.

Under the default train/test split in eval hill-climbing, the test score both picks the winning round and serves as the headline. For a large set, about 150 cases or more, there is an optional three-way arrangement. Train remains the set whose transcripts the analyzer reads to propose changes. A third slice, *validation*, is scored every round and picks the winner. Test is held back until the end, which leaves the final number untouched by round selection. For most evals the extra bookkeeping isn't worth it, so the team should adopt it only if that untouched number matters to them.